# Decision guide: choosing which organizations a tenant usage key request covers

In Claude for Government, a tenant usage key (beta) reads usage and estimated cost across a tenant's organizations through the Analytics API. Several 400 errors concern which organizations a request covers. Pick the fix by what you need to read.

**The code is `organization_excluded` or `all_organizations_excluded`.** The request covers organizations that are excluded. Unless the tenant locks **Tenant usage keys** on, an organization is excluded when its own Config page has **Tenant usage keys** saved as off. It is also excluded when **Analytics API** is saved as off there, the tenant hasn't locked it on, and **Tenant usage keys** isn't saved as on.

| You need | Do this |
| - | - |
| The other organizations | Add `allow_excluded_organizations=true` |
| A fixed set of organizations | Name them in `organization_ids[]` |
| Every organization | On the tenant Config page, choose **Must use this value** for **Tenant usage keys** and save |

The fixed set has a cost: any organization that you don't name, including one created later, is silently absent from the response. With the first option, an excluded organization's usage isn't in `data`, so a missing row doesn't mean zero for it.

**The code is `too_many_organizations`.** More than 500 organizations fall under the request. Narrow it with `organization_ids[]`, which takes up to 100 organizations. The tenant admin portal's **Organizations** page lists each active organization's ID, so you can build the list from there.

**The message is `organization_ids[] may only contain this tenant's organizations`.** The list has to hold your own tenant's organizations and no others. Replace its entries with the `id` values that appear in the response's `organizations`, which look like `org_00000000-0000-0000-0000-000000000000`.